Rosalind administers developer tools for a shipping company. Her colleagues publish Claude Code plugin marketplaces in many repositories under the company's GitHub organization, and she is tired of listing each repository in the managed settings one at a time. She also wants to shut out every marketplace from one outside organization.

Claude Code 2.1.223 added owner wildcard entries for this. An entry of the form `"owner/*"` covers all marketplace repos under one GitHub org, where `owner` stands for the org's name. Two managed settings accept it: `strictKnownMarketplaces` and `blockedMarketplaces`. Rosalind puts a wildcard for her own organization in `strictKnownMarketplaces` to allow all of its marketplace repos, and a wildcard for the outside organization in `blockedMarketplaces` to block all of its repos.